Approval has arrived for the single user profile that covers your Claude Platform application under Enterprise Frontier Safeguards (EFS), and the next move is not yet production use. Send some test requests first, then look in the bucket that you hold and confirm that new objects have appeared there. This check is the verify step of the whole-application setup, and real traffic starts once it is done.